**Debug log looks clean, my mod's row above the prompt still missing. Next step?**

First make sure "clean" means none of these three strings appears in the Claude Code debug log: `ui.render hook skipped`, `does not validate`, or `past the limits of the band`. The first two point to an invalid tree, and the third to rows that together exceed the band's limits.

With those ruled out, suspect another mod hiding your row or drawing on top of it. Turn the other mods off one by one and watch the band above the prompt after each change. If your row reappears, the mod you just disabled is the cause, and you should ask its author to change it.